A head of communications worries that a senior executive using the company's writing agent could shift its tone for everyone. Asana separates using an agent, which it calls an AI teammate, from training it, and Chief Product Officer Arnab Bose said the split is intentional. In Anthropic's September 29, 2026 article, he explained that Asana's communications team holds the pen on voice and tone, so it would be the editors and admins of a writing agent. Bose can draft with that agent but cannot modify its behavior. He added that not everybody needs to understand skills, behavior, and memory: "There are one or two people on the team who become experts, they set it up correctly, and all the other human beings on the team get the same benefits going forward."